An IT administrator, Kofi, worries that an add-on an employee installs in Claude Code could undo what the company has configured. Meanwhile, one developer asks why a certain plugin can't be switched off.

Both questions concern `cc-plugin-sec-default`, a built-in mod. Mods are plugins whose handlers run inside Claude Code, and this one guards what the organization manages from the mods a user installs, in sessions where the guard loads. With it loaded, a user's mod by default can't approve tool calls that `deny` or `ask` rules or `PreToolUse` hooks would stop. A user can't turn it off; an administrator sets the order in managed settings.

On v2.1.333 or later, start a local terminal session and search the **Built-in** tab in `/plugin` for it. A check mark on the **Security default** row means it is loaded. A missing row, or `off by your organization`, means it isn't.